A chat window that prints Claude's answer about a fetched page unchanged should show end users the citations to the original source. A study guide generator that reworks the same answer and merges it with in-house notes is in a different position: its developers decide on appropriate display after consulting their legal team. These two cases make up the display guidance for citations in the Claude API's web fetch tool, where the `citations` parameter must be enabled because it is disabled by default.